**Why shrink a conversation that still fits?**

*My lead wants compaction added to our Claude API tutoring app. We have plenty of room left in the context window, so this looks like busywork to me. What am I missing?*

Fitting in the window is only one of two benefits. Response quality degrades as a conversation grows, so a session can be within the limit and still produce weaker answers than it did early on. Compaction swaps the older turns for a summary that Claude writes on the server, which keeps the active context small.

For a tutoring app with long sessions, that second benefit is a reason to compact even when overflow isn't a concern. Both server-side kinds, compaction on demand and compaction at a token threshold, are in beta.